Laying out a handout in Anthropic's style, a graphic designer needs the exact neutral shades for text and backgrounds, since a near match by eye will not do. The `brand-guidelines` skill, a file of custom instructions for Claude shown in Anthropic's article "How to create Skills" (November 19, 2025), gives four main colors as hex codes, each with a role.

Dark, `#141413`, is for primary text and dark backgrounds. Light, `#faf9f5`, is for light backgrounds and for text placed on dark. Mid Gray, `#b0aea5`, goes to secondary elements. Light Gray, `#e8e6dc`, is for subtle backgrounds.

On a pale page the designer would therefore set primary text in `#141413` over `#faf9f5`. On a dark panel the pair is reversed, with `#faf9f5` text over `#141413`.